A real-estate agency's listing writer is an agent built on Claude Managed Agents with `claude-sonnet-5`. Its developer checks each job on a timer to see whether it has finished. She would prefer to be told, but she wants to avoid beta features, so she wonders whether moving to `claude-opus-5-6` would give her a generally available option.

Managed Agents webhooks replace the timer: Anthropic notifies her HTTPS endpoint of major state changes, such as `session.status_idled`, which fires when the agent is awaiting input. Switching models won't change the release stage, though. Webhooks are in beta on every model, so `claude-opus-5-6`, `claude-sonnet-5` and `claude-haiku-5-5` all have the same status, and none offers them at general availability. She can keep `claude-sonnet-5`, register the endpoint on the Webhooks page of the Claude Console, and use the required beta header `managed-agents-2026-04-01`. This holds on the Claude API and on Claude Platform on AWS.